**Certificates resource of the Tunnels API**

Certificates is a resource in Anthropic's Tunnels API, which is in research preview, requires the `anthropic-beta: mcp-tunnels-2026-06-22` header and may change without a deprecation period. It has four operations: Create Tunnel Certificate, Get Tunnel Certificate, List Tunnel Certificates and Archive Tunnel Certificate. Create and Archive use POST, while Get and List use GET.

```http
POST /v1/tunnels/{tunnel_id}/certificates
GET /v1/tunnels/{tunnel_id}/certificates/{certificate_id}
GET /v1/tunnels/{tunnel_id}/certificates
POST /v1/tunnels/{tunnel_id}/certificates/{certificate_id}/archive
```